**The "Read Before Write" rule**

"Read Before Write" is a ground rule of the `tres-settings-management` skill in the TRES Finance plugin for Claude Code. It governs mutations, the GraphQL operations that change a TRES setting. Before any mutation, the rule tells Claude to always fetch the current value of each setting being changed and to show the user a clear before/after comparison.